**Total beginner. Is there a special command to make Claude produce a file, or some trick to getting good results?**

No special command is needed. Once code execution and file creation is enabled, you describe what you need in a normal message. Two examples are "Create an Excel spreadsheet to track monthly expenses" and "Convert this document into a PowerPoint presentation." Claude generates the file, and you download it from the conversation. Try simple tasks first to learn what Claude can do, then move on to more complex workflows. Be specific about the structure, content and formatting you want. Check the result as well, because you may need to review and refine it to meet your exact requirements.